On an electronics assembly line, a quality tool photographs circuit boards, asks Claude where the bad solder joints are, and converts the returned positions back to the original photo. The conversion code has 1568 written into it from its time on Claude Opus 4.5.

That constant is out of date for Claude Opus 5.6, which applies high-resolution image support automatically. Compared with Claude Opus 4.6, 4.5 and 4.1, two limits rise:

| Limit | Earlier | Claude Opus 5.6 |
|---|---|---|
| Long edge | 1,568 pixels | 2,576 pixels |
| Visual tokens | 1,568 | 4,784 |

Code that rescales point or bounding-box coordinates has to use the higher limits, because the lower ones can give wrong coordinates and send a technician to the wrong joint. The extra detail has a cost as well: a full-resolution image can use about three times as many tokens.